Repricing usage records request by request, at list prices and with the 5-minute cache lifetime, gave Anthropic a per-task cost of $8 USD to $15 USD for each of three models at `high` effort. The records came from Terminal-Bench 3, a terminal-agent benchmark, run on Claude Managed Agents on August 27 to 28, 2026. The models were Claude Opus 5, Claude Opus 4.8 and Claude Opus 4.7, the last of which hit its output cap to end 11 of 148 attempts.